# Listing the Members of an RBAC Group in the Claude API

The Claude API includes an endpoint named List RBAC Group Members, which reports who belongs to a given RBAC Group. It is a read operation, called with the GET method at this path:

```
GET /v1/organizations/rbac_groups/{rbac_group_id}/members
```

Access depends on the type of organization. The RBAC Groups API as a whole is open to Claude Enterprise organizations only, and the member listing shares that restriction. An organization that is not on Claude Enterprise cannot use this endpoint.

The path holds a single variable part, `rbac_group_id`. This path parameter is a string holding the ID of the RBAC Group whose members the caller wants to see. One request therefore covers one group, and listing the members of several groups means sending requests for each group ID in turn. A sample group ID is `rbac_group_012rppKaSVsmTo6NqRDXQXNF`.

A successful call returns an object with three top-level fields:

- `data` is an array of `RBACGroupMember` objects, the members on the current page.
- `has_more` is a boolean.
- `next_page` is either a string or null.

The first field carries the membership itself, while the other two support pagination. Because results arrive in pages, a single response may not contain every member of the group, and a client that needs the whole list has to look at `has_more` and `next_page` as well as `data`.